Capabilities are the declarations carried by every `ClaudeModel` value in Claude for Foundation Models, Anthropic's beta Swift package for Apple's Foundation Models framework on the OS 27 betas. They state what a given Claude model accepts in five areas: sampling parameters, effort levels, adaptive thinking, structured output and image input. The package consults them when it assembles a request and chooses its fields accordingly. The check matters because including a field that the model rejects is a hard error.